Imagine a Claude API conversation that already holds several reports and screenshots, and the user then asks Claude to read one more PDF by URL. The PDFs and images loaded earlier use up part of the request's PDF page and size limits. If the new document would exceed those limits, the web fetch tool returns its `web_fetch_tool_result` as an error with the code `content_too_large`. Dropping attachments that are no longer needed can allow the fetch to go through.